**Q: How do I wire my `McpServer` into Express so `/mcp` requires a bearer token?**

In the Model Context Protocol (MCP) TypeScript SDK, write a function that returns a new `McpServer` with its tools registered through `registerTool`. Pass it to `createMcpHandler` from `@modelcontextprotocol/server`, wrap the result with `toNodeHandler` from `@modelcontextprotocol/node`, and mount it behind the auth check:

```typescript
function createServer() {
  const server = new McpServer({ name: "math", version: "1.0.0" });
  server.registerTool(
    "add",
    {
      description: "Add two numbers together",
      inputSchema: z.object({ a: z.number(), b: z.number() }),
    },
    async ({ a, b }) => ({
      content: [{ type: "text", text: String(a + b) }],
    }),
  );
  return server;
}

const handler = toNodeHandler(createMcpHandler(createServer));
app.all("/mcp", requireAuth, (req, res) => void handler(req, res, req.body));
```

`app` comes from `createMcpExpressApp`, and `requireAuth` is the result of calling `requireBearerAuth`, both in `@modelcontextprotocol/express`. `z` is Zod 4.